A design brief is the most useful form for a prompt that asks Claude to build an interactive diagram tool. It covers four things: what you are learning, how you want to interact with it, where the data comes from, and your aesthetic standards. The first version does not have to be highly specific. You can open with only the experience you want, then add technical constraints as you find out what trips up the build.